A market maker's back-office clerk has a preview of her on-chain wallets in front of her, with one row flagged as invalid and two flagged as already in Tres Finance. She wants to know whether she can upload now.

The tres-wallets-upload skill in the TRES Finance plugin for Claude Code gives Claude three branches. If there are any errors, Claude tells the user to correct and re-paste the data before proceeding, which is the clerk's case. If only warnings for existing wallets remain, it asks: "Ready to upload? Existing wallets will be updated. Type **yes** to confirm." If all rows are valid, it asks: "Ready to upload N wallets to Tres Finance. Type **yes** to confirm."

Once she fixes the invalid row, her two existing wallets put her in the second branch, and her "yes" moves the flow to the final confirmation step.